When a shell command fails once you've enabled Bash sandboxing with `/sandbox` in Claude Code, start with the error text it printed. The sandbox is a set of operating system limits on Claude's commands, and a file write that it blocks ends in an error. The wording depends on the platform: a blocked write to your home folder reports `Operation not permitted` on macOS and `Read-only file system` on Linux or WSL2. Search for the message you received on the page titled "Troubleshoot Bash sandboxing" in the Claude Code docs.